Archived status on a Claude Platform workspace means that the workspace is deactivated while its historical data stays available for reporting. In the Claude Console, a workspace reaches this state when you open its **More actions** menu (three dots) and choose **Archive workspace**, and there is no undo. The Admin API, which manages workspaces programmatically, continues to list the workspace's keys and marks each one as archived.